**Q: When is bolta-checks supposed to kick in?**

The `bolta-checks` skill, included in the "Bolta for Social Media checks" plugin in the Claude plugin marketplace, is meant to be used when Claude is about to call a Bolta tool that takes certain actions. The actions named in the skill's description include posting, replying, reacting, approving, scheduling, turning a post down and deleting. The timing is before the tool call: the skill tells Claude to ask the user ahead of any Bolta action that is public, approved, turned down or final. If Claude is about to call a Bolta tool that schedules or deletes, for example, that is the moment the skill is written for.